A non-zero exit status from a Claude API prompt-caching test means that the repeat request read nothing from the cache. The test sends one representative request two times with identical bytes and prints four usage meters for each send, yet its verdict rests on a single number. That number is `cache_read_input_tokens` in the second response, zero is the failing value, and the script that applies this check is the cache probe.